**Q: We run Claude Code on Amazon Bedrock. My `PostToolUse` hook reads the output of shell commands, but sometimes it fires early and gets nothing. It happens when I type a message while a command is running. Why?**

Your message is moving the command to the background. Claude Code 2.1.359 (January 5, 2027) changed `PostToolUse` hooks on Bedrock, Vertex and Foundry, and in sessions with telemetry off: when a message you send moves a command to the background, the hooks run before that command ends, and they get no output. To keep commands in place instead of letting them move to the background, set this environment variable:

```
export CLAUDE_CODE_DISABLE_BACKGROUND_TASKS=1
```